On a Windows PC shared by several shift supervisors, an administrator preparing to switch Claude Desktop to the offline package runs the listing commands in elevated Windows PowerShell:

```powershell
Get-AppxPackage -AllUsers -Name Claude
Get-AppxProvisionedPackage -Online | Where-Object DisplayName -eq 'Claude'
```

More than one installed package appears. Before changing anything, she has each user sign out of Windows, sign in, start Claude Desktop, and select **☰ > File > Exit**. Then she lists the packages again. One provisioned package with an older `Version` than the offline package, or one package with the same `Version`, each has its own procedure. If there is still more than one package, or the result is anything else, she removes nothing and contacts her Anthropic representative.